**I've been reading about the Zoom Video SDK command channel for my Linux bots. My understanding is that a bot in one session can't use it to send commands to a bot sitting in another session. Is that correct?**

That's right. The Zoom plugin's video-sdk/linux skill, in Anthropic's knowledge-work-plugins repository, describes the command channel, the SDK feature for sending and receiving commands, as session-scoped. It does not span different sessions, so the sender and the receiver must both be in the same session. Two bots that joined separate Zoom Video SDK sessions can't reach each other through it. If you want them to exchange commands over this channel, have both join one session.